**Q: We run srt-proxy behind another proxy. A 502 `parent_unavailable` means the request never left, doesn't it?**

Not necessarily: the request may have been sent. srt-proxy, Anthropic Sandbox Runtime's standalone proxy, routes allowed requests through a parent proxy when started with `--parent-proxy`. Three `X-Deny-Reason` codes are specific to that setup:

- `parent_refused` (403): the parent answered the CONNECT with 407, or with any 403 other than `403 unlisted`, which is reported as `host_not_allowed`.
- `parent_unavailable` (502): the tunnel did not open for another reason, or it failed before a response. The request may have been sent.
- `tunnel_required` (403): with `--parent-proxy`, a request was sent without a CONNECT, whatever its method.